**Our small team runs posts, client chats and appointments through MakeBox. What would the social-workflow part of the AI Social Hub plugin actually help us with in Claude?**

It covers four kinds of work: social content, customer conversations, bookings and sales. The `social-workflow` component ships inside the AI Social Hub by MakeBox plugin on the Claude marketplace, and its description attaches two conditions. It is meant for an authorized AI Social Hub & CRM user, and it helps "where the connector exposes those tools." The connector here is AI Social Hub, the plugin's other component, which connects to `social.makebox.ai`. For your team, posts fall under social content, client chats under customer conversations and appointments under bookings, but help with each one depends on the connector exposing tools for it.